Editing two discovery files looked like the quickest fix to a robotics startup whose firmware-docs MCP server, behind an MCP tunnel, couldn't complete sign-in from Claude Enterprise. Its engineers, though, also use Claude Code on their own laptops against the same server.

The approach under consideration is split metadata: once the authorization server has a tunnel route, both its metadata document and the MCP server's are edited to send Claude through the tunnel. The catch is that every client reading those documents then receives tunnel hostnames, which accept connections only from Claude. Clients on the company's own network, Claude Code on a member's computer among them, can no longer sign in.

Because the startup has such clients, it should set **Tunnel OAuth configuration** instead, a connector setting that holds the URLs and leaves both documents untouched.